**Q: Peer-to-peer distribution of GPL v3 object code: allowed? And must system library parts go with it?**

It is allowed under section 6(e) of the GNU GPL v3.0, whose text appears in the anthropics/skills repository's THIRD_PARTY_NOTICES.md for FFmpeg 7.0.2. The condition is that you inform other peers where the object code and its Corresponding Source (the source code needed to generate, install, run and modify the work) are being offered to the general public at no charge under subsection 6d, the designated-place method. On the second point, section 6 says that a separable portion of the object code whose source code is excluded from the Corresponding Source as a System Library need not be included when you convey the object code work.